Four numbers sit on the dashboard for a video streaming service's internal coding agent: time per task, review pass rate, tokens, and spend. Claude Fable 5.1 acts as the lead agent and delegates to subagents, the helpers that take on parts of a job. The owner is about to stop pausing the lead during delegation and wants to know which numbers should move.

On coding tasks, one of them should. Letting the Claude Fable 5.1 lead keep working while subagents run brings average time to completion down, while quality, token usage, and cost stay similar. The change takes a subagent-starting tool that returns immediately, results passed back in later `user` messages, and a separate tool for waiting. The owner should read the time figure as an average, since Claude Fable 5.1 still often waits and only the runs where it carries on produce the gain.